**Five reserved groups for Inference hooks header names**

Reserved header names are off limits for the custom request headers that Claude Enterprise Inference hooks send with verdict requests. They fall into five groups:

1. Request-framing headers, such as `Content-*` and `Host`.
2. Proxy and cookie headers.
3. Client-address headers, such as `X-Forwarded-*`.
4. The `webhook-*` signature headers.
5. Names with the `X-Anthropic-*` prefix.

Any other name must consist of standard HTTP token characters and use `-` rather than `_`.